**crm-autopilot: the approval gate in the log-call example**

The approval gate is step 5 of six in the log-call example of the crm-autopilot skill, which belongs to Anthropic's small-business plugin. It treats the example's two HubSpot writes differently. Creating the new contact, for an attendee who was not yet in HubSpot, is announced to the user before the write happens. The call activity is written inline, because the user explicitly asked to "log this call".